An Owner, meaning a member with the Owner or Primary Owner role, handles the first and last steps of a Claude Enterprise MCP (Model Context Protocol) tunnel setup. The first is creating the tunnel and its tokens under **Organization settings > Tunnels** (`https://claude.ai/admin-settings/tunnels`). The last is adding the connector under **Organization settings > Connectors**. The middle step belongs to the infrastructure team, which takes the tokens and runs the tunnel stack, a few containers, in the organization's own network.